Halfway through a cleanup, the developer of a grant-application writing tool finds two problems. The tool calls Claude on Amazon Bedrock and Claude Models on Google Cloud (Google managed), tagging requests by nonprofit client. One AWS account is connected to the company's internal-usage organization, not the one serving clients on the Claude API. There are also more Google Cloud projects to connect than self-service will accept.

Both problems concern links for user profiles, which give each end customer an ID. An account or project that sends those IDs is linked to the organization that creates the profiles. The Verification Portal can't move such a link: it refuses anything already linked to another organization, and you can't unlink it yourself. It also caps the number of links. The developer should contact the Anthropic account team for both changes, the move and the links beyond the limit.